**Q: Our organization uses customer-managed encryption keys. I assumed that ruled out moving our old Claude Design work into Claude. Is that right?**

No, it's allowed. An organization with customer-managed encryption keys (CMEK) can move individual projects, lists of projects, design systems, or everything at once from standalone Claude Design (claude.ai/design) to Claude.

The gap is on the standalone side. Standalone Claude Design doesn't support CMEK, so data kept there might not be encrypted under your key. A project that moves becomes an artifact in Claude, and from then on CMEK applies to it just as it applies to artifacts you create in Claude directly. The standalone site closes on December 14, 2026.